Console's inline session runner lets a developer test a Claude Managed Agents (beta) agent on the same Claude Console page where it was configured. Three things can be done there: start a test session directly, send messages, and watch the event stream. No other method is faster for checking that the system prompt and the tool selection produce the behavior the developer expects.